**Letting a Claude Code cloud session reach your own hosts**

A project may need hosts that the default allowlist leaves out, such as `api.example.com` and `registry.example.com`, or all subdomains of `internal.example.com`. In a Claude Code cloud environment, each one goes on its own line, and the subdomain case is written with a leading `*.`:

```text
api.example.com
*.internal.example.com
registry.example.com
```

Set **Network access** to **Limited** and put the lines in the **Allowed domains** field. If your organization has the unified HIPAA configuration applied, a separate procedure in which an Owner allows the domains replaces this one.